Olu inherited a script full of hand-rolled `fetch` calls to one of Claude Platform's beta endpoints. One call starts a new record, another looks a record up by ID, and a third pulls the collection. He has written his own types for each reply and wants to drop them.

The script talks to /v1/dreams, which the Anthropic TypeScript SDK exposes as the beta Dreams resource, `client.beta.dreams`. The three calls map directly. `create({ ...params })` issues POST /v1/dreams, and `retrieve(dreamID, { ...params })` issues GET /v1/dreams/{dream_id}. Each of those returns a `BetaDream`, the SDK's type for a single dream. `list({ ...params })` issues GET /v1/dreams and returns a `BetaDreamsPageCursor` instead.

```ts
// client: the SDK client; params: each call's request parameters
const created = await client.beta.dreams.create({ ...params });
const fetched = await client.beta.dreams.retrieve(dreamID, { ...params });
const dreams = await client.beta.dreams.list({ ...params });
```